**`Config.dollars()`: estimating Claude API cost**

`dollars()` is a method of the `Config` class in the Claude Cookbook's latency optimization notebook (Python). It receives four token counts, for a single call or summed over a task: input tokens, cache writes, cache reads and output tokens. Each count is multiplied by the model's per-million-token rate from the `PRICE` table, the products are added, and the sum is divided by 1,000,000. If the configuration used fast mode, the result is doubled through `FAST_PRICE`, which is 2.0.

```python
def dollars(self, tokens):
    usd = sum(tokens[kind] * rate for kind, rate in PRICE[self.model].items()) / 1e6
    return usd * (FAST_PRICE if self.speed == "fast" else 1)
```